# Pre-flight checklist for a multiple-choice batch that uses prefill

You plan to run a set of multiple-choice questions through the Claude Message Batches API, using the beta `POST /v1/messages/batches` endpoint, and you want each answer to begin at the letter. Prefill suits this: if `messages` ends with an `assistant` message, the response picks up immediately from that text. One item of the `requests` array would look like this, with `MODEL_ID` as a placeholder:

```json
{
  "custom_id": "sun_question",
  "params": {
    "model": "MODEL_ID",
    "max_tokens": 16,
    "messages": [
      {"role": "user", "content": "What's the Greek name for Sun? (A) Sol (B) Helios (C) Sun"},
      {"role": "assistant", "content": "The best answer is ("}
    ]
  }
}
```

Confirm these points before sending.

- **The model supports prefill.** Some models do not, and on those, creating a message that ends with a partial `assistant` response returns a 400 error.
- **The question set fits.** One batch takes from 1 to 100,000 requests.
- **Every question has its own ID.** Results may come back in a different order than the requests, so score answers by `custom_id`. Keep each ID unique in the batch and within 64 letters, digits, underscores or hyphens.
- **The body is final.** The batch begins processing immediately once it is created.
- **The schedule has room.** Completion can take up to 24 hours.